A field-geology notebook for iPad labels rock samples at remote outcrops with no signal, then writes long trip reports back at camp. Its developer is hunting for a setting that routes easy requests to the device and hard ones to Claude.

With Claude for Foundation Models (the beta Swift package for Apple's Foundation Models framework, OS 27 betas), that decision belongs to the app. Every `LanguageModelSession` is handed the model the app wants it to use. For reports, she passes Claude:

```swift
let session = LanguageModelSession(
  model: ClaudeLanguageModel(name: .opus5_5, auth: auth)
)
```

For sample labels she creates a session with Apple's on-device model, which is fast and available offline but sized for lightweight tasks. Claude suits work needing larger context or frontier reasoning. Both run through the same session API, so changing the `model:` argument is enough to switch.